**Which object do I call? A decision guide for the Zoom Video SDK for Windows**

The Zoom plugin for Claude, found in the partner-built folder of Anthropic's knowledge-work-plugins GitHub repository, carries a Windows API reference (skills/video-sdk/windows/references/windows-reference.md) based on https://marketplacefront.zoom.us/sdk/custom/windows/. Its method for finding an object is to begin at `IZoomVideoSDK` and follow return types through five levels. The cases below apply that method.

**If nothing is set up yet,** call `CreateZoomVideoSDKObj()` to get the singleton `IZoomVideoSDK*`. Call `initialize(params)` once, which returns `ZoomVideoSDKErrors`. Event callbacks are registered with `addListener(delegate)`, whose return type is `void`.

**If you want your own camera on or off,** use `startVideo()` or `stopVideo()` on `IZoomVideoSDKVideoHelper`. Both return `ZoomVideoSDKErrors`. This helper has no control over remote users' video.

**If you want a participant's video,** go to that participant's `IZoomVideoSDKUser`. Choose `GetVideoCanvas()`, which returns an `IZoomVideoSDKCanvas*`, when the SDK should render it. Choose `GetVideoPipe()`, which returns an `IZoomVideoSDKRawDataPipe*`, when you need raw YUV frames.

**If you want a participant's shared content,** the same user object has `GetShareCanvas()` for SDK rendering and `GetSharePipe()` for raw frames.

**If you want to share,** use `IZoomVideoSDKShareHelper`. A monitor calls for `startShareScreen(monitorId)` and a window for `startShareWindow(hwnd)`, where `hwnd` is the window handle. End with `stopShare()`.

**If you need to check or lock sharing,** `isOtherSharing()` tells you whether someone else is sharing and `isShareLocked()` whether sharing is locked, each as a `bool`. `lockShare(lock)` locks it.